Protecting the current database from a failed load is why a self-hosted Claude Managed Agents restore uses a second one. The sequence begins with stopping clients and self-started workers. Next comes creating the second database, then promptly repeating any `CONNECT` restrictions or default privileges that the current database has, since any PostgreSQL role can otherwise connect and read live session text. The backup is then loaded into that database, which is named after the current one with a suffix: `<database>_restored`.